# Worked example: reading the retrieval log of a re-ranked RAG system

Level 3 of the Claude Cookbook guide "Retrieval augmented generation" (July 2024) is a Python pipeline in which a vector search proposes documents and Claude picks the top 3. Its recorded evaluation came from older models (Claude 3 Haiku for generation, Claude 3.5 Sonnet as judge), so absolute values will differ on current ones. Here is an entry from that log:

```
20
Evaluating Retrieval:   9%|▉ | 9/100 [00:07<01:19,  1.15it/s]
1,19,10
[1, 19, 10]
```

The first line is the number of candidates handed to the re-ranker. The progress bar shows question 9 of 100 at 1.15 iterations per second, in line with the whole run, which made one re-ranking call per question and averaged roughly a question a second.

The third line is the index text from Claude's reply and the fourth is the parsed list. Other entries had spaces, as in "0, 4, 7", and parsed equally well because the code splits on commas and strips whitespace.

The indices themselves show what re-ranking changed. Index 19 was the last of 20 vector-search results and moved up to second place. Another question produced `[9, 5, 0]`, which put the tenth candidate first.

Every 10 questions the log printed running averages of precision (the share of retrieved documents that were correct), recall (the share of correct documents that were retrieved) and MRR (mean reciprocal rank, which rewards placing a correct document early):

| Questions processed | Precision | Recall | MRR |
|---|---|---|---|
| 10 | 0.50 | 0.80 | 1.00 |
| 50 | 0.44 | 0.70 | 0.88 |

All three figures were higher at question 10 than at question 50.